# Questions and answers: what remains after a deletion involving Claude Tag

Claude Tag is Claude working in Slack. Several actions related to it are described as deleting or forgetting, and each leaves something specific behind.

**Someone told Claude to forget a note. Is it gone?**
It is gone from use, but earlier versions remain stored. Memory is the set of notes Claude saves, held with a scope (a workspace's or channel's Claude Tag settings). When someone in the channel tells Claude to forget an entry, or an Owner deletes entries from the scope's memory files, Claude no longer reads the entry and the memory files view no longer shows it. Claude goes on responding. Prior versions of that memory stay with the scope until the scope's data is deleted.

**A member deleted their own Claude account. Did their Claude Tag data go too?**
On Team and Enterprise plans, it did not. The organization still holds its Claude Tag data about that person, including direct-message conversations, notes, and the account link that joins their Slack and Claude accounts. Claude stops responding to them. A member who wants the link and its tokens removed can select **Disconnect** in Slack first and delete the account afterward.

**Our whole Claude organization is being deleted. What is left?**
All Claude Tag data for every paired workspace is deleted along with the organization, and Claude no longer responds. The deletion doesn't uninstall the Slack app. The app's installation credential, the token it uses to read and post in the workspace, remains until the app is uninstalled, so uninstall it from each workspace in Slack as well. Some records about a self-hosted Agent Proxy have no set expiry.